Oluwaseun, a DevOps engineer, has been handed a key for reading his organization's event history and a half-finished shell script. The script has the URL but a blank where the credential goes, and he is unsure which header to fill in.

For the activity feed of Anthropic's Compliance API, `GET /v1/compliance/activities`, the documented example request sends the compliance API key as a bearer token in the `Authorization` header. It reads the key from an environment variable named `ANTHROPIC_COMPLIANCE_API_KEY`:

```bash
curl https://api.anthropic.com/v1/compliance/activities \
    -H 'anthropic-version: 2026-10-21' \
    -H "Authorization: Bearer $ANTHROPIC_COMPLIANCE_API_KEY"
```

He sets that variable in the script's environment and keeps the word `Bearer` before the key. The double quotes around the `Authorization` header let the shell substitute the variable's value, whereas single quotes would send the variable name literally.